**Swapping an old login for a new one**

A developer on an event-ticketing assistant is scripting a rotation that adds a fresh credential and removes the stale one. From the verbs, he guesses that the script uses `vaults.create` and `vaults.delete`.

On Claude Models on Google Cloud (Anthropic managed), those two IAM permissions apply to the vault itself, the container that holds credentials. Creating, changing or deleting a credential inside it needs `vaults.update`:

```
POST   /v1/vaults/{vault_id}/credentials
POST   /v1/vaults/{vault_id}/credentials/{credential_id}
DELETE /v1/vaults/{vault_id}/credentials/{credential_id}
```

If the script archives the old credential with `POST /v1/vaults/{vault_id}/credentials/{credential_id}/archive`, the permission checked is `vaults.archive`. Reading a credential with `GET /v1/vaults/{vault_id}/credentials/{credential_id}` needs `vaults.get`. The roles `roles/claude.user` and `roles/claude.admin` hold all three permissions, while `roles/claude.viewer` holds only `vaults.get` among them.